A latency profile, in the `/claude-api latency-optimize` workflow, is an account of what an application's users wait for and where that time goes. It is built by reading the code that calls the Claude API along with any timing logs, and it comes before questions are asked or changes are timed. No eval (a test of answer quality) is required for it. The list of options and the proposed diffs can also be produced without one, although none of them can then be called a win.